Twice this week Annika was woken by an alert about an agent job that failed to start, and both times the next hourly attempt went through unaided. She wants her alert rule to tell passing trouble from lasting trouble. Deployment runs in Claude Managed Agents (beta), listed by `GET /v1/deployment_runs`, report two similar-sounding values in `error.type` that mean different things.

`session_rate_limited_error` says that session creation was rejected due to rate limiting. The deployment's schedule keeps firing, and subsequent runs may succeed, though success is not guaranteed. `session_creation_rejected_error` says that the session create request was rejected with a non-retryable validation error.

Annika changes her rule accordingly. A lone `session_rate_limited_error` is logged for the morning, and she is paged only if it repeats. A `session_creation_rejected_error` pages her at once, and she reads the error's `message` for the description.